**A successful response with less cached than expected**

Sometimes a Claude API call completes normally, yet the cache holds only part of the prompt, or nothing. One explanation is that the developer left breakpoint placement to the platform and the prompt ended in a block that cannot be a cache target. The platform then settles on the closest earlier eligible block without saying so, and it caches nothing if that search comes up empty. This quiet behavior belongs to automatic caching, the mode set by `cache_control` at the top level of the request.